**`include_unset` and `user_ids[]` on user preferences**

`include_unset` and `user_ids[]` control who appears in the Claude Compliance API user preferences list (`GET /v1/compliance/organizations/{org_uuid}/user_preferences`, beta, Claude Enterprise only). By default, a member is listed only if they set `conversation_preferences`, `cowork_global_instructions` or both, and their instructions are not withheld, meaning hidden by the endpoint. With `include_unset=true`, every current member is listed, and unset or withheld values are `null`. The `user_ids[]` parameter takes up to 10 user IDs and narrows either list.